Fallback credit, which discounts a Messages API retry on another Claude model after a refusal, has beta availability on seven platforms. They are the Claude API, Amazon Bedrock, Amazon Bedrock (bedrock-runtime), Claude Platform on AWS, Claude Models on Google Cloud (Anthropic managed), Claude Models on Google Cloud (Google managed) and Microsoft Foundry. Its beta header is `fallback-credit-2026-07-01`.